The roster reference to a worker agent in Claude Managed Agents (beta) is a pointer and nothing more. The roster is the list of agents that a coordinator may delegate to. A worker named there runs on the `model`, `system` and `tools` of its own definition, and its tokens are billed at its own model's rates, not at the coordinator's. In this Python SDK value, `worker` is an agent created earlier on `claude-haiku-5-5`, so its work is charged at Claude Haiku 5.5 rates.

```python
multiagent={"type": "multiagent_20261001",
            "subagents": {"type": "enabled",
                          "predefined_agents": [worker.id, {"type": "self"}]},
            "workflows": {"type": "enabled"}}
```